**Questions and answers: easily missed sensitive actions in the Claude Admin API**

In a Claude Console organization, a sensitive action is an Admin API request that can change access, weaken protections, or move data, and it should carry an access token. Paths here follow `https://api.anthropic.com/v1/organizations`.

*Do workspace-level membership changes count?* Yes. Adding a member with `POST /workspaces/{workspace_id}/members` counts, along with `POST` (role change) and `DELETE` (removal) on `/workspaces/{workspace_id}/members/{user_id}`.

*Is switching on an API key included?* Both routes are: `POST /api_keys/{api_key_id}/enable`, and `POST /api_keys/{api_key_id}` carrying `"status": "active"`.

*When is archiving a workspace sensitive?* `POST /workspaces/{workspace_id}/archive` is sensitive for a workspace with External Storage attached. Creating, changing and activating that storage are sensitive too, through `POST /external_storage`, `POST /external_storage/{external_storage_id}` and `POST /external_storage/{external_storage_id}/activate`.

*Does merely testing an OpenTelemetry destination count?* It does: `POST /telemetry_destinations/{destination_id}/test` is a sensitive action. So are adding a destination (`POST /telemetry_destinations`), changing or deleting it (`POST` or `DELETE /telemetry_destinations/{destination_id}`), and adding or removing a workspace (`POST` or `DELETE /telemetry_destinations/{destination_id}/workspaces/{workspace_id}`).

*My access token gets a 400 with no error code when I change an admin's role. What now?* Confirm that the credential is one that can manage admins and that the sending address meets the conditions. When both are in order, managing admins by API might be unsupported in your organization, and the Claude Console is the place to try next.